**Before sending text that Claude helped write**

A passage that Claude only shortened or rephrased still has to be read before it goes out, just like a passage Claude drafted. The sender's name is on the message, which makes each claim the sender's to defend. The writing itself should proceed piece by piece and in rounds, with feedback given in every round. Together these form the three rules for writing with AI in the Claude Academy course AI Fluency for Scientists (beta).